Slowing the request rate is the advice for certain deployments of Claude Opus 5.6 and Claude Sonnet 5.6 that use JSON output schemas: Amazon Bedrock, Vertex AI, and setups with HIPAA readiness or a customer-managed encryption key. There, even a single schema makes it more likely that the organization exhausts its share of schema compilation time. The general remedies are to try again later or to send fewer distinct schemas. The error being addressed is `schema_compilation_rate_limit_exceeded`, a 429 on the Claude API and a 529 on Bedrock and Vertex AI.